Independent investment advisors and Charles Schwab Investment Management, Inc. ("CSIM") receive custody, trading and the support services of Charles Schwab & Co., Inc., member SIPC, through Schwab Advisor Services™. Advisors who custody with it are the audience for the Schwab Advisor Services connector in the Claude marketplace, whose listing gives this account of what the business provides and to whom.